**Q: Once I've decided which tasks go to AI and which I do myself, is that list settled?**

No, it is meant to change. The key takeaway of the lesson "Come up with starting use cases for AI", part of the Claude Academy course AI Fluency for Scientists (beta), has three parts. Know which work you want AI to help with and which work you will keep. Write that down. Then update it as you learn more. In the lesson, the written form is a two-line summary that you produce after reading Claude's advice on your notes. Work may stay with you because it needs your judgment or because you want your skills to stay sharp.